**Fast Decision Tree: rejoin or resume fails**

The Fast Decision Tree of the Contact Center Web 5-Minute Preflight Runbook, part of the partner-built Zoom plugin in Anthropic's knowledge-work-plugins repository, ends with a branch on failed rejoins and resumes in Zoom Contact Center. Its text is: "Rejoin/resume fails -> lifecycle callbacks or deep-link/scheme config mismatch." Elsewhere the runbook tells iOS integrations to forward app lifecycle callbacks.